Claude Opus 4.6, which the Claude API identifies as `claude-opus-4-6`, accepts two kinds of input: text and images. Whatever mix of the two it receives, the response comes back as text. Images therefore travel in one direction only, into the model. The model is a legacy release in the Opus line that remains available, and Claude Opus 5.6 is the current Opus model.